Roughly twenty to fifty tasks is the sample size for reading an eval's items closely. Where category or difficulty labels exist, the draw is stratified across them; where they do not, it is uniformly random. Only these sampled tasks receive the per-task checks, such as clear success criteria and correct labels. The user is encouraged to read a few tasks personally as well, because people notice problems that a checklist misses. Anthropic's eval-audit-and-sweep skill defines this procedure as Tier 2 of its task audit.